A user who already has an MCP server gets two containers from the setup, mcp-proxy and cloudflared. A user with nothing to expose yet gets a third as well: hello-mcp, an optional FastMCP sample server. Together they form the small stack on the host that serves an Anthropic MCP tunnel, and the plugin that builds it is mcp-tunnels.